**`update_tasks(group)` in the Managed Agents reference loop (Python)**

`update_tasks(group)` reconciles running asyncio tasks with the current tool calls of a Claude Managed Agents session (beta namespace; Python 3.11+, `anthropic` 2.19.0+). It runs after the history loads and after every streamed event. Tasks are keyed by step and call ID, where the step is prompting or running. Keys that no longer apply are cancelled and missing ones are started, so a closed, dropped or externally decided call loses its prompt or running task.

```python
def update_tasks(group) -> None:
    steps = {(next_step(call), call.id): call for call in calls.values()}
    for key in tasks.keys() - steps.keys():
        tasks.pop(key).cancel()
    for (step, call_id), call in steps.items():
        if step and (step, call_id) not in tasks:
            tasks[step, call_id] = group.create_task(step(call))
```